Five infrastructure channels at a hosting company all need Claude to reach the same repositories, websites, and tools, and the admin has been tracking the list in a spreadsheet. Claude Tag, the product that runs Claude in Slack, groups these in a bundle: the set of connectors, domains, repositories, plugins, and instructions that Claude uses in the workspaces and channels the bundle applies to. One bundle applied to the five channels replaces the spreadsheet.

Bundles are part of the admin settings at `claude.ai/admin-settings/claude-tag`. When the team needs something the organization hasn't added yet, the admin adds the new connector, plugin, or skill from the **Claude's connectors** and **Skills and plugins** tabs. Most controls in these settings need the Owner role or, on the Enterprise plan, the **Claude Tag Admin** permission.